A board-game publisher wants an agent that proofreads rulebooks and runs small scripts to check card counts. Its only developer has begun renting a virtual machine for those scripts, mostly out of habit, and now dreads keeping it locked down.

Claude Managed Agents (beta) offers two places for an agent's tools to run, and the choice decides who secures the sandbox. In a cloud environment, Anthropic secures it. In a self-hosted sandbox, the publisher does, and it takes on both isolation and hardening.

Cloud is the recommended option unless the tools must run on infrastructure you control. Nothing about checking card counts requires the publisher's own machine, so the developer can give up the rental and create the environment with `"type": "cloud"` in its `config`, setting `networking` to `limited` in the same request.